Whether Anthropic has already approved the app determines how you widen a Sign in with Claude app (beta) beyond your Claude Console organization. An approved OAuth app whose homepage is on a proven domain can move straight to **Any Claude user**. An unapproved one moves to **Test users only**: list as many as 10 members as test users first, save, and then publish it for review, knowing that other members may lose sign-in meanwhile. Both choices are under **Who can link** on the **Settings** tab.